**Changing a user's role in a workspace through the Claude API**

To give a user a different role in a workspace, send a POST request to the path below, filling in the workspace's ID and the user's ID.

```
POST /v1/organizations/workspaces/{workspace_id}/members/{user_id}
```

The request body names the role that the user should have from then on, such as `"workspace_developer"`. In the Claude API, this operation is called Update Workspace Member.